# Code review: triggering a deployment on Claude Platform on AWS

A teammate submitted this shell script for running a deployment through the beta Run Deployment Now endpoint on Claude Platform on AWS:

```bash
curl https://aws-external-anthropic.$AWS_REGION.api.aws/v1/deployments/$DEPLOYMENT_ID/run \
    -X POST \
    -H 'anthropic-version: 2026-10-21' \
    -H 'anthropic-beta: managed-agents-2026-04-01' \
    -H "Authorization: Bearer $ANTHROPIC_API_KEY"
echo "session finished"
```

**Comment 1, the URL is right.** The regional host is correct, and `$DEPLOYMENT_ID` fills `deployment_id`, the endpoint's only path parameter. That parameter is the string that uniquely identifies the deployment being run.

**Comment 2, replace the credentials.** The bearer API key was copied from the `api.anthropic.com` example. Anthropic's AWS example signs the request with SigV4 using AWS keys and sends the session token in `x-amz-security-token`.

**Comment 3, name the workspace.** `anthropic-workspace-id` is one of the endpoint's three optional headers. It is a string, as is `anthropic-version`, while `anthropic-beta` is an array of `AnthropicBeta` values. The AWS example sends it, so this script should follow suit.

**Comment 4, remove the final message.** The response is a `BetaManagedAgentsDeploymentRun`, which reports success or failure of session creation. Session lifecycle is outside what it records, so it gives no grounds for printing "session finished".

Revised request:

```bash
curl https://aws-external-anthropic.$AWS_REGION.api.aws/v1/deployments/$DEPLOYMENT_ID/run \
    -X POST \
    -H 'anthropic-version: 2026-10-21' \
    -H 'anthropic-beta: managed-agents-2026-04-01' \
    --aws-sigv4 "aws:amz:$AWS_REGION:aws-external-anthropic" \
    --user "$AWS_ACCESS_KEY_ID:$AWS_SECRET_ACCESS_KEY" \
    -H "x-amz-security-token: $AWS_SESSION_TOKEN" \
    -H "anthropic-workspace-id: $ANTHROPIC_AWS_WORKSPACE_ID"
```